A logistics company's IT team runs a nightly job that adds new dispatchers to its Claude Console organization. The job has always used a long-lived secret from a config file, and the team lead worries about what a stolen copy could do.

The Admin API has a category for calls like this one. In a Claude Console organization, a request counts as a sensitive action when it can change who has access, weaken the organization's protections, or move its data. Inviting a dispatcher changes who has access, so it belongs in that group.

The credential to send with sensitive actions is an access token carrying the `org:admin` scope. Such a token is short-lived. If it ends up in a log or a shared screenshot, the harm is limited, which addresses the team lead's concern about the stored secret.